**Briefing: the StackQL MCP Server plugin**

The StackQL MCP Server is a plugin listed in the Claude marketplace, where its page carries an "Add to Claude" link. The listing makes two statements about it, one on what the plugin does and one on how it is packaged.

*What it does.* The listing calls the plugin a "SQL-native query and provisioning engine for cloud infrastructure." Three things are named in that phrase. The language is SQL. The jobs are querying and provisioning. The target of both jobs is cloud infrastructure.

*How it is served.* According to the listing, the engine is served over MCP, the Model Context Protocol, and the command that serves it is:

```
stackql mcp
```

*How it is packaged.* The plugin ships as a multiplatform bundle, meaning one package that holds builds for more than one operating system. The listing names three binaries inside it:

- darwin
- linux
- windows

Choosing among the three falls to the host, which selects a binary via `platform_overrides`.

The two identifiers in the listing belong to different steps. `platform_overrides` concerns which of the bundled binaries the host picks, while `stackql mcp` concerns how the SQL engine is offered over MCP.